To bring the server class, the transports and the validation library into an MCP (Model Context Protocol) server that already depends on v1 of the TypeScript SDK, a file imports `McpServer` from `server/mcp.js`, `StreamableHTTPServerTransport` from `server/streamableHttp.js` and `StdioServerTransport` from `server/stdio.js`, all under `@modelcontextprotocol/sdk`, along with `express` and Zod's `z`.

```typescript
import { McpServer } from "@modelcontextprotocol/sdk/server/mcp.js";
import { StreamableHTTPServerTransport } from "@modelcontextprotocol/sdk/server/streamableHttp.js";
import { StdioServerTransport } from "@modelcontextprotocol/sdk/server/stdio.js";
import express from "express";
import { z } from "zod";
```

This set is the quick-reference import list of the Node/TypeScript guide in Anthropic's mcp-builder skill, which sends new servers to a v2 guide.